**The Cloud tab in my Claude Code VS Code extension says "Couldn’t load cloud sessions", while a colleague's says "Remote server is not connected". Separate bugs?**

If you both sit behind a proxy that inspects TLS traffic, they can share a cause: Claude Code doesn't yet trust the proxy's certificate. In that situation the **Cloud** tab can display any of these:

- `Couldn’t load cloud sessions`
- `Cloud sessions could not be loaded`
- `Cloud sessions could not be read right now`
- `Your organization's policy could not be checked`

Your colleague's `Remote server is not connected` is what earlier versions show. On extension version 2.1.307 or later, point `NODE_EXTRA_CA_CERTS` in `~/.claude/settings.json` at the proxy's root CA certificate.